**Where's the checksum in Compliance API list responses? I've read every field twice and can't find it, or a total either.**

You haven't missed anything. The list endpoints of Anthropic's Compliance API return neither a checksum nor a `total_count` field. That rules out the familiar check of comparing your export against a number or hash supplied by the server.

The evidence has to come from your own integration. Page through until `has_more` is `false`, and keep a log of each run containing the starting cursor, the terminal `last_id`, the number of records exported, the run timestamp, and the `request-id` of the final page. That log is what attests that the export run was complete.